**Q: My company has Claude on a Team plan. I assumed any paying customer could enter the Claude 4 Invite Contest. Was I wrong?**

Yes. Payment was not what decided eligibility. The Claude 4 Invite Contest, the referral drawing for four months of the Max plan, was available only to users on the Free, Pro and Max plans. Team plan users were not eligible, and neither were Enterprise plan users or people using the API through the Console.

So someone on the Free plan could take part, while a Team plan user could not. Two further conditions applied to everyone: participants had to be at least 18 years old, and they had to be existing Claude users located in one of the eligible countries or regions.